**`--plugin-dir` for developing a mod**

`--plugin-dir` points a Claude Code session at a plugin directory, and it's the flag to use while developing a mod (a plugin that extends Claude Code through hooks). Aim it at your working copy:

```bash
claude --plugin-dir ./first-mod
```

The flag matters because a plugin that was copied at install runs from that copy. Changes you make to the original files don't reach the copy Claude Code runs, so they have no effect.